A procurement lawyer at a food distributor has an hour before she configures an AI governance assistant, and she wants to gather the right paperwork first. What should be in the folder?

Part 5, "Seed documents," of the cold-start-interview skill in Anthropic's ai-governance-legal plugin (claude-for-legal repository) takes 3-4 minutes and asks for five kinds of document, if they exist:

1. An AI or acceptable use policy, internal or public-facing, which shows committed positions.
2. A prior AI impact assessment or AI risk assessment, even a rough one.
3. Key vendor AI agreements or AI addenda, showing what was actually agreed.
4. A model inventory or AI system register, even a spreadsheet listing what AI runs where.
5. An allowlist or blocklist of approved or prohibited tools, or a tiered approved vendor list.

Having none of them is described as "fine and not unusual"; she just says so and Claude works with what she has.